**`user.custom_tool_result` event**

`user.custom_tool_result` returns the output of a custom tool, one that your code runs, to a Claude Managed Agents session. `custom_tool_use_id` names the call, `content` holds text blocks, and `is_error` is `False` on success. If the tool raises, send the failure text with `is_error` set to `True`; the agent reads that text. This Python pattern uses "(no output)" in place of empty text.

```python
try:
    text, is_error = run_custom_tool(call) or "(no output)", False  # your code
except Exception as error:
    text, is_error = f"{call.name} failed: {error}", True
reply = {
    "type": "user.custom_tool_result",
    "custom_tool_use_id": call.id,
    "content": [{"type": "text", "text": text}],
    "is_error": is_error,
}
```